Rafael runs a trivia newsletter and uses a Python script to get short explanations from Claude through the Anthropic API. His workaround for follow-ups is to retype the whole topic each time, since a bare "Write another sentence" once came back off subject.

He can keep the short follow-up if he sends the conversation history with it. The first user question, Claude's assistant reply and the follow-up user message travel together in one request. With `answer` holding Claude's first reply, the list looks like this:

```python
messages = [
    {"role": "user", "content": "Define quantum computing in one sentence"},
    {"role": "assistant", "content": answer},
    {"role": "user", "content": "Write another sentence"},
]
```

Given this complete context, Claude understands that "Write another sentence" means expanding on the quantum computing definition. The API stores no messages, so Rafael's script has to send the full list on every call.